A finance engineer has already uploaded a payout ledger with `uploaded = client.beta.files.upload(...)` in the Anthropic Python SDK. Now she needs Claude to calculate on it rather than read it as text.

The code execution tool, which lets Claude run code in a sandbox, can receive the file. The Claude Cookbook's cost optimization guide of August 9, 2026 combined three pieces: the Files API beta header, the tool definition, and a `container_upload` block next to the question. `MODEL` holds the model ID.

```python
r = client.messages.create(
    model=MODEL,
    max_tokens=2048,
    extra_headers={"anthropic-beta": "files-api-2025-04-14"},
    tools=[{"type": "code_execution_20260120", "name": "code_execution"}],
    messages=[{
        "role": "user",
        "content": [
            {"type": "container_upload", "file_id": uploaded.id},
            {"type": "text", "text": "What was the total paid_usd on collision claims with a 2024 loss_date?"},
        ],
    }],
)
```

Sandbox container time is billed hourly beyond a free monthly allowance, in addition to tokens.